**How do I resume a Claude Tag session? Is there a --continue?**

There is no `--continue` or `/resume` to run in Claude Tag. Tagging `@Claude` in a Slack thread with a task starts a session, and each reply in that same thread continues it. The thread does the job that those commands do in Claude Code, so to pick work back up you reply where you left off, which works for as long as the session is kept. A session stays attached to the thread it started in. You can't carry it to another thread, and tagging `@Claude` with a task in a different thread starts a separate session.